**Rewriting a Ruby agent loop that compacted at 100,000 tokens**

A Ruby tool runner that used to compact automatically at 100,000 tokens keeps that behavior on Claude API version `2026-10-21` once its client-side hash is swapped for a server-side trigger:

```ruby
# Before
runner = client.beta.messages.tool_runner(
  # ...
  compaction_control: {enabled: true, context_token_threshold: 100_000}
)

# After
runner = client.beta.messages.tool_runner(
  # ...
  betas: ["compact-2026-01-12"],
  context_management: {
    edits: [{type: :compact_20260112, trigger: {type: :input_tokens, value: 100_000}}]
  }
)
```

Other thresholds are allowed as long as they reach at least 50,000 tokens. The summary is now produced inside the API by the beta `compact_20260112` edit, configured through `context_management:`.